**Q: Top level of Claude Cowork adoption: what does it look like?**

Level 4 is the highest rung of Anthropic's Claude Cowork maturity model, which runs from Level 0 to Level 4, and it means creating a plugin for every department. A plugin at this level is a curated bundle provisioned by an admin, and Sales, Legal, Finance and Marketing each run one. It builds on the lower rungs, where users turn tasks into skills (markdown files that run a task the same way every time) and then bundle and schedule them. Anthropic's guide "Deploying Claude across your organization" names the company's own Legal plugin as the example.